A woman who runs a small online candle shop keeps her ad accounts, blog, social profiles and traffic reports in separate tabs. She wants one conversation in which the marketing for all of them can be planned and carried out.

Helena by Enrich Labs, a plugin listed in the Claude marketplace, is built for that job. Its listing calls it "Your AI marketer for paid ads, SEO, email, social, and analytics." The plugin connects Claude to an autonomous AI marketing agent that plans and executes growth marketing across connected channels from a single chat.

To use it, she chooses Add to Claude on the listing. The channels that Helena acts on are the brand and integrations already connected to her Enrich Labs account, so those connections set what the chat can reach.